A nutrition-supplement retailer's agent writes sourced ingredient reports, and the developer proposes telling it to hurry as a way to save money at no loss. The saving is real, but it is a tradeoff. Anthropic tested two changes on a single Claude Opus 5.5 agent at `medium` effort on the Claude API: a sentence ending the task ("Time matters here: do not spend time that can be avoided, and the earlier a correct result is obtained, the better.") and a clock such as `[elapsed 252s]` before every request.

On DRACO, 100 deep-research tasks scored from 0 to 100 against expert-written rubrics, average cost fell from $1.13 USD to $0.44 USD per task. The typical task took 47% less time at 60% lower cost. The score dropped 4.1 points (95% interval 2.9 to 5.2 lower), which the retailer has to weigh against the saving.